Bain & Company rolled out Claude to all 19,000 of its employees, adding it to the firm's suite of AI platforms and tools. The rollout covered both client work and internal operations. Bain's partnership with Anthropic, announced on August 25, 2026, builds on this deployment, which serves as a reference point for how Bain advises clients on enterprise rollouts.